Rosa has a half-finished checkout redesign on a feature branch and wants Claude to add the remaining tests on top of it, without touching the main line. Her brother, learning to code, has no project at all and just wants to try building something.

Claude Code cloud sessions, which run Claude Code on cloud infrastructure, cover both cases at claude.ai/code. Rosa picks her repository in the repository selector below the input box, then changes the branch in the control that follows it. Claude starts from her feature branch instead of the default one.

Her brother doesn't need to choose a repository. In the same repository selector at claude.ai/code he selects **No repository** or **Start from scratch**, and the session starts without one.